**Q: A Claude Code session on our self-hosted runner started a background service, and the service kept running after the session stopped. Shouldn't the runner have killed it?**

It doesn't. When a Claude Code self-hosted runner stops a session, it sends no signal to a process that is still alive after its shell command exited. A service that daemonized is the typical case. What ends such a process is destroying the container or VM it lives in. So run each runner process in a fresh container or VM that gets torn down when the runner process exits, with `--capacity 1` and the default `--drain-grace-sec 0`. Self-hosted environments, which run cloud sessions on runners inside your network, are in public beta on Team and Enterprise plans.